Reviewers checking a contract draft from Claude Cowork often want to know which parts need attention first. Including the line "flag anything you're not confident about" in the review prompt gives them that starting point. If they also want the draft to follow a structure and voice they already prefer, they can place an example they like in the working folder, the folder Claude reads from, for Claude to match.